Nightly checks of a desktop music-notation app run on Claude Opus 4.6 from a Python script. The maintainer wants Claude to take screenshots and click through the app, and she wonders what the request needs beyond a tool entry.

With Claude Opus 4.6, the computer use tool is in beta and requires the beta header `computer-use-2025-11-24`. The same header is required for Claude Opus 4.7, Claude Sonnet 4.6 and Claude Opus 4.5. These four models support computer use only through the `computer_20251124` tool version, not the `computer_toolset_20260801` toolset, and the header goes on every request.

In the Python SDK she uses the beta namespace and passes the header through `betas`:

```python
betas=["computer-use-2025-11-24"]
```

Bash or text editor tools in the same request do not need the header. Claude Opus 4.5 is deprecated on Anthropic-operated platforms, which matters if she considers switching to it.